Looking under `client.beta.organization` for a way to register end customers in Python leads to the wrong place. That accessor holds Anthropic's Admin API, which manages the organization itself: members, invites, workspaces, API keys and so on. End customers are recorded as user profiles, which belong to a different API at `/v1/user_profiles`, one that is called with a Developer API key or a `workspace:developer` token instead of an Admin API key. The Python SDK exposes it directly on the client, so the call to write is `client.user_profiles.create(...)`.